**Case study: one group, three members, three outcomes on the Security posture page**

An organization on claude.ai has Security posture available to it, which is the precondition for any role to open the Security posture page. It wants a small group to attest there without becoming Owners. On the Roles settings page (https://claude.ai/admin-settings/roles, under **Organization settings**), it creates a custom role, opens the role's **Admin permissions** tab, and sets the **Security posture** row to **Can manage** instead of the row's other setting, **Can view**. **Owner access**, a separate row on that tab, is not granted. The role is then assigned to a group on the same page.

**Mei** has the role type **Custom** on the Members page. She gets what was intended: she can see the page, attest and clear attestations, and she cannot turn the page off.

**Daniel** is in the same group, but his role type is **Admin**. Custom roles give page access only to members whose role type is **Custom**, so the group's role does nothing for him here, just as it would do nothing for a **User**. He also holds **Owner** in the parent organization, which does not count: the role must be held in the organization itself. With no qualifying access, he cannot see the page.

**Aisha** has the role type **Custom** and also belongs to a second group, whose custom role has **Owner access**. Two levels fit her, and the first match in a fixed order applies: **Owner**, **Primary owner** or **Owner access**, then **Can manage**, then **Can view**. She can therefore turn the page off and on as well.